**Does the `ant` CLI have anything for watching a Managed Agents session?**

It has a connect command:

```bash
ant beta:sessions connect
```

This command serves two purposes for a session in Claude Managed Agents, which is in beta. It can open the same session viewer that you would otherwise reach from the Sessions page of the Claude Console, or it can follow the session directly in your terminal. Choose the viewer when you want the timeline minimap, transcript, and Inspector panel, remembering that the viewer is limited to Developers and Admins. Choose the terminal when you'd prefer to stay on the command line.